The plan title in the new look of the Claude Code VS Code extension gained a function in version 2.1.336: it brings back the plan tab. Comments are available there while the plan waits for approval. Anthropic's changelog lists this change for the new look, the extension's newer interface.